Darnell administers Claude for a company that has its own model provider. He has written company instructions and listed MCP servers in the admin console, yet he has been pasting the same material into a wiki for developers who work in a terminal.

Claude Code 2.1.359 (January 5, 2027) added an organization's instructions and MCP servers from the admin console to Claude Code in a terminal. This applies to organizations with their own model provider that a terminal can use.

The release also made a sign-in problem visible. When Claude Code can't see a person's Enterprise Admin Console sign-in, such as with a locked Keychain, and uses that person's own login or API key, it shows a warning. Darnell can ask developers who report that warning to check first whether their Keychain is locked.